Lucía builds a Claude Code mod, an add-on she shares with teammates, that lists their open review tasks. She has two complaints: the mod has no good way to alert someone who is looking at another window, and each list row is a button with its status text placed awkwardly beside it.

Claude Code 2.1.295 (October 8, 2026) addressed both. It added `$.ui.notify` for mods, which raises a native notification through the user's own notification setting and says which channel sent it. Each teammate's alert therefore follows the setting that person chose.

The same release let a mod's `Button` take children, which may be strings and `Text`. Lucía can put the task name and a chip or a dim detail inside the `Button`, so the whole row is one pressable element.